Priya maintains an assistant that has left behind a folder of conversation logs. She wants the lessons in those logs turned into notes that an agent can keep, and she needs a starting point for wording the request.

Anthropic's claude-cookbooks GitHub repository has one at `managed_agents/example_data/memory_distill/prompts/work_request.md`. The file is an example prompt template for memory distillation with Claude Managed Agents, Anthropic's hosted runtime for stateful, tool-using agents. Distillation here means reading transcripts and writing what they show into a memory directory. The template calls this to "dream," and its opening line reads:

```
Dream over the transcript files listed below: distill what they show into the memory directory at {mem_dir}.
```

Priya replaces `{mem_dir}` with the location of her memory directory and lists her transcript files in the block of inputs that follows that line.